Lovable's "Build from inspiration" capability starts from an existing app or website that the user likes. The user takes a screenshot of it and uploads the image, and Lovable, the app building platform powered by Claude, builds something inspired by it. According to Lovable's Claude Marketplace listing, the user can then tailor the result to their own preferences.